**A refusal arrived in the middle of a streamed tool call. Why no fallback?**

*I've used server-side fallback on the Claude API for a while. This time the stream was partway through a tool call, the refusal hit, and no other model took over.*

That outcome is expected. Server-side fallback, the beta feature enabled by `server-side-fallback-2026-07-01`, normally has the API retry a refused request on another model. It makes an exception for streaming responses in which a tool-use block is still open at the moment of the refusal: those aren't retried.

The retry falls to your code in this case. Send the request again yourself, and redeem the fallback credit when you do.